Which Claude models a person can use in Claude for Government, and which usage limits apply to them, depends on a named level of access called the seat tier. Whether that person can get into the organization admin portal is a different question, answered by their role. An owner who wants to change someone's models or limits therefore looks at the seat tier, while an owner who wants to change portal access looks at the role.